**Three misconceptions about Claude, cloud providers and data retention**

The terms that govern Claude data on a cloud platform depend on who the data processor is. Two Anthropic arrangements come up below. Zero data retention (ZDR) keeps prompts and responses from being stored at rest after the response returns, with exceptions for law and misuse. HIPAA readiness permits retention under safeguards for protected health information.

**"Anything on AWS works the same way."** Claude Platform on AWS and Amazon Bedrock differ. Claude Platform on AWS uses the first-party Claude API's data retention policy, offers ZDR on request, and offers HIPAA readiness under requirements documented for that platform. With Amazon Bedrock, the data processor is the cloud provider, and equivalent controls are found in Bedrock's own data retention and compliance policies.

**"If the name says Google Cloud, Google processes the data."** That holds for only one of the two variants. Claude Models on Google Cloud (Google managed) has the cloud provider as processor. Claude Models on Google Cloud (Anthropic managed) has Anthropic in that role, and its retention policy is identical to the first-party Claude API's.

**"Anthropic's Claude API retention policy applies wherever a Claude model runs."** It covers platforms on which Anthropic processes the data. For Amazon Bedrock and for the Google managed variant on Google Cloud, questions about retention periods or compliance controls are answered by the data retention and compliance policies of those platforms.